Suppose a developer ends the wrong user's link between an OAuth app and a Claude account in the Sign in with Claude beta. No action brings the old record back. The user must sign in once more and approve offline access, and doing so creates a new sign-in connection instead of reviving the previous one. The step that caused this, and that can't be undone, is unlinking.